To see when a repository joined an organization's Claude Code Review configuration, query the Claude Compliance API activity feed at `GET /v1/compliance/activities`. Adding a repository to the org-level configuration produces an entry that gives the repository's name and owner, its configuration ID and its review trigger mode. The entry follows the `ClaudeCodeReviewRepositoryAdded` schema object, and its `type` value is `claude_code_review_repository_added`.